Ingrid leads a customer support team whose work is spread across a chat app, a mailbox, a wiki and a ticket board. She wants to know whether an assistant can draw on those tools.

The productivity plugin in Anthropic's knowledge-work-plugins repository includes MCP connections, its links to outside tools, in five categories. Chat is Slack, used for team context and message scanning. Email and calendar is Microsoft 365, used for action item discovery. The knowledge base is Notion, for reference documents. The project trackers, used for task syncing, are Asana, Linear, Atlassian, monday.com and ClickUp. The office suite is again Microsoft 365, for documents.

If Ingrid's team uses Slack, Microsoft 365, Notion and Linear, each has an included connection. The plugin's CONNECTORS.md file lists alternative tools in each category.